**Computer use stops working after a switch to Claude Haiku 5.5**

A computer use integration built for Claude Haiku 4.5 gets a 400 error on Claude Haiku 5.5 (released October 7, 2026) if it still sends `computer_20250124`. The fix differs by where the requests go, so a product deployed on more than one platform may need two configurations. On Amazon Bedrock, send `computer_20251124`. On Google Cloud or the Claude API, adopt the `computer_toolset_20260801` toolset.